After updating Claude Code, Hiro notices that an old inventory tool on his laptop was slow to connect once and quick the next day. His company uses Amazon Bedrock, so he had assumed protocol changes would skip him.

The tool is a local (stdio) MCP server. Claude Code 2.1.292 (October 6, 2026) changed these connections to negotiate MCP protocol version 2026-07-28 by default on every install, including Bedrock, Vertex and Foundry. The release also improved startup for stdio servers that ignore the newer protocol check: after one slow connect they are remembered for 7 days and connected the older way without the wait. That matches what Hiro saw. To opt out of the newer negotiation, he sets this value:

```bash
MCP_PROTOCOL_NEGOTIATION=legacy
```